A platform engineer at a research firm is setting up an agent whose whole job is to open public web pages and write short summaries of them. Before giving it any network access, she wants to know how narrowly such a job can be described.

The NVIDIA OpenShell policy example in Anthropic's claude-quickstarts repository has a profile for this kind of agent, named `hello`. Its task file is `managed-agents/self-hosted-sandboxes/openshell-policy/policy/profiles/hello/task.md`, and it reads in full:

```
Agents on this profile fetch public web pages and summarize them. They should
need read access to the sites a task names, through curl, and nothing else.
```

That gives her three limits. The access is for reading, the tool is curl, and the destinations are the sites that the task names. Because these agents only fetch and summarize, the file says they should need nothing beyond that.